**Q: I've managed portfolios for years, and each quarter I want to see whose holdings are off target. How would I ask the Financial Advisors plugin for Claude about that?**

That request falls under Portfolio Rebalance Review, one of the six uses named in the Financial Advisors listing on the Claude marketplace. The listing illustrates it with this example prompt: "Show me which households have drifted from their target allocation this quarter". The prompt asks across households, sets the period to the current quarter, and measures drift against each household's target allocation. Per the listing, the plugin reviews portfolios for rebalancing using data from the advisor's custodian, CRM, and planning platforms.